Listing sessions in the Zoom Cobrowse SDK API takes a different endpoint depending on whether the sessions are live or past. According to the Cobrowse SDK API reference in the partner-built Zoom plugin for Claude, live sessions are listed by this request, whose operation ID is `Listlivesessions`:

```
GET /cobrowsesdk/live_sessions
```

Past sessions are listed by a second request, whose operation ID is `Listpastsession`:

```
GET /cobrowsesdk/past_sessions
```